# Worked Example: Defining an Agent in Code with the Python Agent SDK

A team wants its agent's configuration to come from the program instead of from settings files on each developer's machine. The function below accepts objects built elsewhere in the program and assembles `ClaudeAgentOptions`.

```python
from claude_agent_sdk import ClaudeAgentOptions


def build_options(reviewer, plugin_configs, sandbox_settings, hook_config):
    return ClaudeAgentOptions(
        setting_sources=[],
        agents={"reviewer": reviewer},   # AgentDefinition
        plugins=plugin_configs,          # list[SdkPluginConfig]
        sandbox=sandbox_settings,        # SandboxSettings
        hooks=hook_config,               # dict[HookEvent, list[HookMatcher]]
        include_hook_events=True,
    )
```

The first argument, `setting_sources=[]`, disables user, project, and local settings. Omitting it would leave the default `None`, which loads all sources. The empty list has limits: endpoint-managed policy loads regardless, and server-managed settings are fetched when the session authenticates with an organization credential on an eligible configuration.

Next come the extensions. The `agents` dictionary defines a subagent named `reviewer` programmatically. The `plugins` list, empty by default, loads custom plugins from local paths, and `sandbox` configures sandbox behavior from code.

The `hooks` dictionary (default `None`) holds the configurations for intercepting events. Because `include_hook_events` is `True` instead of its default `False`, hook lifecycle events also show up in the message stream as `HookEventMessage` objects.

Suppose the team later goes back to filesystem settings and adds `skills`, the option that limits the main agent's skills. Deleting the `setting_sources` line would then load only user and project settings. To keep local settings alongside `skills`, the team has to set `setting_sources` explicitly.